After reading an old team wiki note about two reporting endpoints, a developer at a board-game rules helper tries to add a monthly Claude spending summary to the admin panel. She searches the SDK's methods for `usage_report` and `cost_report` and finds nothing.

Nothing is wrong with her installation. The `usage_report` and `cost_report` endpoints are the legacy Usage & Cost Reports on Claude Platform. They are curl-only and are not available in the SDKs, so no SDK method exists to find. She should also check whether her platform offers them. The endpoints and the platforms that offer them are documented at `https://platform.claude.com/docs/en/manage-claude/usage-cost-api.md`.

Since these reports are legacy, the Usage and Cost Analytics API deserves a look too. Its page, `https://platform.claude.com/docs/en/manage-claude/usage-cost-analytics-api.md`, covers its beta header and has a migration table from the legacy reports.